**Six Months of Claude Code: What Shifted Between March and September 2026**

**March 2026: the starting point.** Anthropic's aggregate data on Claude Code usage begins here and runs through September 2026.

**Across the period: developer behavior.** Prompts per session stayed steady, yet each prompt did more. Claude ran 3.3x longer per prompt, with more than 40% more model calls per prompt, and interruptions dropped 68%. Developers grew about twice as likely to connect a tool server or use a skill, and they were a third less likely to paste text into a prompt.

**Over the same six months: features added to Claude Code.** Anthropic worked to keep the cache, the store from which Claude re-reads earlier context, intact.

- Small actions such as refreshing a login became less likely to break the cache unintentionally.
- Larger actions, including adding instructions mid-conversation and loading tools on demand, were also made less likely to break it.
- On newer models such as Claude Opus 5.5 and Fable 5.1, effort levels became changeable during a session without a cache reset.
- Developers using API keys and cloud providers gained the option of a one-hour cache lifetime, which subscribers already had.
- Forked subagents began starting from the parent's cache instead of paying again for the same context.

**The outcome Anthropic reported.** Longer sessions with more context would be expected to produce more cache misses. The reverse happened: input that misses the cache fell by more than 50%. Anthropic said this was less specific to Opus 5.5 and more the result of the Claude Code features added over those six months.